**Q: Why does Tab act differently depending on where I am in Claude Docs? It nests my bullets but skips across my table.**

The Tab key in Claude Docs depends on where you are. On a list line, Tab indents and Shift+Tab outdents. In a table, Tab advances to the next cell and Shift+Tab goes back to the previous cell. Those keys are identical on Mac and Windows.

List lines also have bracket shortcuts that do the same job as Tab and Shift+Tab. Cmd+] indents and Cmd+[ outdents on a Mac, while Windows uses Ctrl+] and Ctrl+[. Like the Tab versions, the bracket versions are for list lines.